Setting up signing in with Claude, a beta option for MCP connectors, takes five steps:

1. Create the OAuth app.
2. Write the sign-in code.
3. Test the connector.
4. Publish the app for review.
5. Submit the sign-in option for review.

Anthropic reviews both the OAuth app and the sign-in option. In this order, the option is submitted after the app is live. If the Claude Console offers it, the two can be submitted together.